Every morning at an online furniture store, one support agent spends the first hours reading new messages and dragging them into folders for delivery, returns and assembly help. Pressing problems wait in the same pile as casual questions. A developer is asked to automate the sorting.

The task is known as ticket routing, and Claude can perform it through the Claude API. Claude classifies each customer support ticket by intent (what the customer wants), by urgency and by other criteria. The work follows a sequence. The developer writes a classification prompt, which is the set of instructions telling Claude how to label a ticket, and deploys it. After that, the developer evaluates the routing and improves it. The store's past tickets serve as the sample set for testing.